**Q: I copied a `configs` entry from my Claude Managed Agents agent toolset over to an `mcp_toolset`, with `type` and `allowed_domains` still in it. Fine as is?**

Remove both. An MCP (Model Context Protocol) `configs` entry accepts only three keys: `name`, `enabled` and `permission_policy`. It has no `type` field, and the web settings that `web_search` and `web_fetch` accept in the agent toolset, such as `allowed_domains`, don't apply. For `name`, use the bare tool name exactly as the MCP server reports it.

For an allowlist, switch the server's tools off in `default_config` and switch the chosen ones on in `configs` (the tool name below is a placeholder):

```json
{
  "type": "mcp_toolset",
  "mcp_server_name": "linear",
  "default_config": { "enabled": false },
  "configs": [{ "name": "<tool name>", "enabled": true }]
}
```